# Keep, replace, or delete: storage after an MCP tunnel connect token leak

A leaked connect token on a Claude Enterprise MCP tunnel lets its holder take requests meant for your MCP servers. After an Owner revokes it and issues new ones, the engineer has to treat each place that stored the token correctly.

| Item | Install | Action |
| --- | --- | --- |
| Secret named in `tunnel.connectTokenSecret` | Helm, stored by you | Record its name, switch to a new Secret, delete it last |
| Secret named `mcp-tunnel` | Helm, stored by you | Keep |
| Secret written by a secrets tool | Helm | Keep, have the tool write the new token, change `tunnel.tokenVersion` |
| `data/connect-token` | Docker Compose | Store the new token at this path |

**The recorded name.** Write it down before editing your values, since the final step deletes that Secret. Because it contains the leaked token, two actions are ruled out: setting the old name again, and rolling back to a revision that names it. Delete it only after confirming that the pods read the new Secret and no other.

**The look-alike.** The deletion covers the recorded Secret alone, never `mcp-tunnel`. An install with another name uses that name in place of `mcp-tunnel`.

**The file.** On Docker Compose, the path is relative to the deployment directory, and the file gets mode `0400` with owner and group `65532`:

```bash
(
  sudo -v && printf 'Connect token: ' && read -rs TOKEN; echo
  [ -n "$TOKEN" ] && printf %s "$TOKEN" |
    sudo install -m 0400 -o 65532 -g 65532 /dev/stdin data/connect-token &&
    sudo ls -l data/connect-token
)
```

Look for the current time and a nonzero size in the listing, then recreate the tunnel client.